**Support reply: "Can we run Claude Mythos 5.2 with async tools on AWS?"**

Thanks for writing in about Claude Managed Agents. You asked whether a session on Claude Platform on AWS can pair `claude-mythos-5-2` with async tools, the feature that lets an agent keep working and answering messages while its tool calls run.

That pairing isn't listed. Async tools are in beta on Claude Platform on AWS, as they are on the Claude API and on Claude Models on Google Cloud (Anthropic managed), but the model lists differ. The three Claude Mythos models, `claude-mythos-5-2`, `claude-mythos-5-1` and `claude-mythos-5`, appear for the Claude API and for Claude Models on Google Cloud (Anthropic managed) only.

You have two ways forward.

**Stay on Claude Platform on AWS and choose another model.** These eleven are listed on all three platforms:

- Fable: `claude-fable-5-2`, `claude-fable-5-1`, `claude-fable-5`
- Opus: `claude-opus-5-6`, `claude-opus-5-5`, `claude-opus-5`, `claude-opus-4-8`
- Sonnet: `claude-sonnet-5-6`, `claude-sonnet-5-5`, `claude-sonnet-5`
- Haiku: `claude-haiku-5-5`

**Keep Claude Mythos 5.2 and use another platform.** Either the Claude API or Claude Models on Google Cloud (Anthropic managed) lists it.

Whichever you pick, the feature is switched on the same way. Send the required beta header `managed-agents-2026-04-01`, and include this field in the request that creates the session:

```json
{
  "async_tools": {"type": "enabled"}
}
```

The snippet shows only the async tools field, so add it to the rest of your creation request. The setting applies to the one session being created, which means each session that should use async tools needs the field in its own creation request.